Checking on a running tool call and collecting its result later was judged a real requirement for certain production deployments of the Model Context Protocol (MCP), namely those that wrap long jobs such as code migrations or research runs. The evidence came from Amazon's own teams and its external customers. This conclusion was reached in SEP-1686 (Tasks), a proposal dated 2025-10-20. It now serves as a historical record of the experimental tasks feature in the `2025-11-25` specification, and the draft specification moves tasks into the `io.modelcontextprotocol/tasks` extension.